**What the `--permission-prompt-tool` tool can't approve**

In Claude Code, `--permission-prompt-tool` names an MCP tool that handles permission prompts in non-interactive mode. That prompt tool has a limit on its authority: it can't approve an MCP tool that is marked as requiring user interaction. If the prompt tool returns an `allow` result for such a tool, Claude Code converts the result to a deny. The restriction requires Claude Code v2.1.199 or later.

```bash
claude -p --mcp-config ./mcp.json --permission-prompt-tool mcp__permissions__approve "query"
```